# Decision guide: does a topic belong in MCP's FSIG or elsewhere?

A finance-related question about the Model Context Protocol (MCP) does not automatically belong to the Financial Services Interest Group (FSIG). In the table, IG means Interest Group and WG means Working Group.

| Topic | Where it belongs | What FSIG does |
| - | - | - |
| General security threat modeling, MCP-wide attack-surface analysis | Security IG | Supplies financial-sector requirements and incident review use cases, and draws on the resulting threat models |
| OAuth flows, scopes, client registration, token handling | Authorization IG | Shares a boundary with that group on identity and access control for sensitive financial data |
| Trust and sensitivity annotations | Tool Annotations IG | Provides requirements, since these annotations bear directly on financial tool exposure |
| Observation of tool calls | Interceptors WG | Brings use cases |
| Server provenance and publishing metadata | Registry WG | Has financial supply-chain and admission concerns that intersect with this work |

Two kinds of request fall outside FSIG without a related MCP group named to receive them.

The first is a product-specific compliance guide, meaning step-by-step configuration for one host application, one cloud platform or one institution. FSIG treats such a guide as documentation for that product, not as protocol work.

The second is legal, regulatory or commercial advice, or coordination of it. FSIG does not interpret law, take regulatory policy positions, handle procurement or commercial terms, or engage with regulators or industry bodies on their behalf.

A participant who wants to change how token handling works should therefore go to the Authorization IG, while one who can describe what a financial institution requires from a threat model has input that FSIG passes to the Security IG.